**Q: I figured Claude counts usage by number of messages. So why do some of my inputs seem to cost more than others?**

Claude usage is measured in tokens. They are the unit of measurement in two situations: when you monitor a usage bill, and when you want to know at what point a rate limit will kick in. Claude Academy has a piece on your exact question, "Tokens: why some inputs cost more than others", in the AI Fluency collection. It teaches what a token is, how to predict how many tokens a given piece of text will use, and how tokens encode meaning.